**Is there an API that shows what each person in our company did with Claude on a particular day?**

Yes. The Claude API has a List User Activity endpoint, part of the beta organization analytics API: `GET /v1/organizations/analytics/users`. It returns activity metrics for each user in your organization for a given day, sorted by email address. Results come back in pages, and each response's `next_page` cursor leads to the following one.

```
GET /v1/organizations/analytics/users?date=2026-03-02
```

The endpoint is open to organizations on a Claude Enterprise plan, and the API key needs the `read:analytics` scope. If one row per user is more than you want, `filter[]` narrows the results to specific members, groups or a chat project, and `group_by[]` produces aggregates per RBAC (role-based access control) group.